Slow session startup in a Claude Code self-hosted environment (public beta, Team and Enterprise plans) can be examined with three Prometheus histograms from the runner, the process running cloud sessions on your machines. Total init time is in `claude_code_self_hosted_runner_session_init_duration_seconds`. On Claude Code v2.1.345 or later, the time spent in `connect`, `prepare`, `sources`, `branches` and `launch` is under the `step` label of `claude_code_self_hosted_runner_session_init_step_duration_seconds`. That same minimum version applies to `checkout` hook timings, split by a `result` of `ok`, `failed` or `timeout` in `claude_code_self_hosted_runner_checkout_hook_duration_seconds`.